**Eligible customers for Linked billing**

Linked billing, a beta feature of Claude Platform OAuth, lets the customers of your product pay for their Claude API usage through their own Claude organization. It can bill a customer only when that customer's organization pays Anthropic directly for API usage, with either prepaid credits or invoiced billing. Two kinds of organization are excluded. The first is any organization billed through a cloud marketplace, meaning AWS, Google Cloud, or Azure. The second is an organization that has only a Claude subscription and no Claude API access of its own.